**Putting an MCP token endpoint behind TLS for Claude Code**

A reverse proxy or a tunnel that terminates TLS gives an MCP server's OAuth token endpoint an HTTPS address, which Claude Code's v2 runtime accepts for token requests. With that setup, also configure the server so that the address it advertises is the `https://` one. Moving the endpoint to HTTPS, by this route or another, is the recommended answer when Claude Code reports `Refusing to send credentials to non-https token endpoint`.